The lane-booking helper for a bowling alley chain runs on Claude and should handle reservations, shoe sizes and league nights. Staff currently skim conversations once a week, long after visitors have asked it for essay help or coding tips. The developer wants off-topic traffic stopped as it happens.

Anthropic's guardrail for this is screening requests and replies. Put a lightweight model on both sides of the conversation: it checks what end customers send, and it checks what Claude returns. Anything outside the task, in this case bowling bookings, gets declined. Screening is among the measures that keep limits working in a non-promptable offering, which is one where the product enforces restrictions on what end customers can send, see, or both. For the incoming side, the guide "Mitigate jailbreaks and prompt injections" shows how to check what end customers send.